**Worked example: a Linux developer updates to Claude Code 2.1.359**

Ines works on Linux. Her user settings turn on `sandbox.enabled`, she sets `CLAUDE_CODE_SUBPROCESS_ENV_SCRUB`, and one of her repositories lives on an SMB share mounted as `cifs`. After updating to Claude Code 2.1.359 (January 5, 2027), she meets three differences.

*The sandbox is active in all her projects.* That release made `sandbox.enabled` in user settings apply to every project. Ines wants it off in one scratch repository only, so she opens Claude Code in that folder and runs:

```
/sandbox
```

*An excluded command can't reach a cache folder.* The command is listed in `excludedCommands`, yet the sandbox's file limits stop it. On Linux, 2.1.359 changed `CLAUDE_CODE_SUBPROCESS_ENV_SCRUB` to apply the `sandbox.enabled` file limits even to `excludedCommands`. Since the command both reads and writes the folder, she allows the path with `sandbox.filesystem.allowRead` and `sandbox.filesystem.allowWrite` in her user settings.

*Bash commands on the share produce no file diff.* This was deliberate. On SMB (`cifs`) mounts under Linux and WSL, the diff could cause `mv` or `git gc` to fail and lose files, so 2.1.359 made Bash commands skip it there. Ines could keep the diff by setting `bashEditDiffEnabled` to true, but she moves files on the share often and leaves the new default in place.